**Q: The inspector named three work orders in our nonconformance report (NCR), but the data links only one to the heat. How does root-cause-capa in Claude for Manufacturing treat the other two?**

They go on the timeline, labelled "per NCR text, not a data join", and every conclusion resting on them says so. The skill counts a work order as a *data join* only when a record ties it to the lot, the part or the event, such as a lot number on its row or a receipt against it. A mention in the NCR's free text is not such a record. The stated reason is that calling all three a clean traceability join widens the suspect scope on an assertion, and the scope is the number a customer gets told.